Jonah in communications fears his Artifacts were wiped when his Claude Enterprise organization moved from the chat-only to the unified HIPAA configuration. They weren't deleted. The move turns Artifacts off, including existing ones, and an Owner brings them back by accepting the notice again on the Artifacts page of Organization settings.

Other settings also turn off, and an Owner restores them here:

- Ask your org and interactive content: Capabilities > Data sources
- Connectors in artifacts: Capabilities > Visuals
- Claude for Microsoft 365's "Let Claude work across apps": Office Agents
- Claude Design and Claude Science: each product's own page
- Cloud session sharing: Data and privacy > Sharing
- Computer access: Capabilities > Remote sessions

Restoring a feature doesn't change whether the Business Associate Agreement covers it. Members like Jonah also have to approve their local scheduled tasks again.